A consultant builds document-sorting tools for clients on different clouds, and his laptop carries settings for several of them. He signed in with `ant auth login`, yet the Anthropic CLI (`ant`) sends requests through one client's cloud instead of his saved profile.

The credential order explains it, since the first match wins. After API keys, auth tokens, an explicitly named profile and Workload Identity Federation environment variables, `ant` checks platform settings in this sequence:

1. Claude Models on Google Cloud (Anthropic managed)
2. Claude Platform on AWS
3. Microsoft Foundry (`ant` 2.6.0 or later)
4. Amazon Bedrock (`ant` 2.15.0 or later)

The active or default profile on disk comes last and applies only when nothing earlier matches. Naming the profile with `--profile` or `ANTHROPIC_PROFILE` places it ahead of all four platforms.